A clean reading of `programs.efs.status` can't settle whether a marked customer may stay on zero data retention (ZDR), because some refusals never show there. Platforms serving Claude therefore respond to word from Anthropic exactly as they would to a status result that calls for a stop. Either way, the customer's requests for the models covered by the platform's ZDR terms are sent to 30-day retention, and that move is what stopping ZDR consists of.